**Q: Claude Code on Vertex is contacting downloads.claude.ai. What for? Can it be disabled?**

One documented reason is model settings. Claude Code 2.1.311 changed Claude Code on Bedrock, Mantle, Vertex and Foundry to load model settings from a signed file on downloads.claude.ai. Vertex here is Google Cloud's Agent Platform, Mantle is Amazon Bedrock's Mantle endpoint, and Foundry is Microsoft Foundry. The change names all four, so your Vertex setup is covered. To turn off loading that file, set:

```
CLAUDE_CODE_MODEL_CATALOG=off
```